**A colleague told me customers sometimes ask ASAPP's AI agent whether it's human, and even thank it. Did that really get reported?**

Your colleague has it right. Anthropic's case study on ASAPP, a company that builds AI for contact centers, reported both behaviors among customers talking to GenerativeAgent, ASAPP's Claude-powered customer service product. Customers often asked mid-conversation whether they were speaking with a real person, and they said "thank you" to GenerativeAgent at the end. The case study attributes this to how convincing the interaction quality is. It describes the question as coming up "often" and gives no percentage or count for either behavior.